**Q: How does the Claude API skill decide between its full and lite eval report builders? I figured it searches my workspace for the best one.**

It doesn't search the project. Exactly one place is checked: the extracted skill directory, shown as the "Base directory for this skill" when the skill loads. If `shared/evals/report/build-report.mjs` exists there next to `build-report-lite.mjs`, the full builder is chosen. Otherwise the lite builder runs.

A file named `build-report.mjs` that turns up anywhere else must not be run. That covers one found in your project and one copied into the project in order to run it from there. Since the full builder is not extracted with the skill, the lite report is the usual result.